**Lab notebook: an overnight evaluation on Claude Opus 4.6 and Claude Opus 5.5**

*Setup.* Compare both models on multi-turn tasks. The Opus 5.5 arm replays its saved thinking blocks through the Message Batches API.

*Entry 1.* The Opus 4.6 arm errored at once. My config paired `budget_tokens=10000` with `max_tokens=1000`. With extended thinking on Opus 4.6 and earlier models, the thinking budget has to be lower than the output limit. I kept the budget and raised the limit:

```
thinking: budget_tokens=10000, max_tokens=16000
```

*Entry 2.* The Opus 5.5 batch finished with no `errored` items. Later I noticed that my loader normalizes whitespace in old user turns. That is a history edit, meaning a change to a message that precedes a saved thinking block. Why did nothing fail?

*Entry 3.* Batches are lenient by default. With `prefix_mismatch_behavior` unset, blocks that fail the history-editing check are dropped or, on some models, can be let through, and the item still completes. An item becomes `errored` only when the value is `"error"`. Last night's run may therefore have lost thinking blocks silently.

*Entry 4.* Would an ordinary, non-batch request have warned me? Not reliably. On Claude Opus 5.5 and Claude Fable 5.1, and on Claude Mythos 5.1 outside the Claude API, Vertex and Foundry, the unset state may or may not give the 400. The value `"error"` always gives it when history changed.

*Decision.* Remove the normalization. Rerun the Opus 5.5 arm with `thinking.block_binding.prefix_mismatch_behavior: "error"` under beta `thinking-binding-controls-2026-08-01`, so any remaining edit shows up as an `errored` item.